A social media coordinator notices that her company's casual posts and its formal proposals read very differently. She asks how both can be said to sound like one company.

Tribe AI's Brand Voice plugin for Claude Cowork answers through the "voice constant, tone flexes" model in its brand-voice-enforcement skill. Voice is the brand's personality, and it stays constant across all content. Tone adapts by content type and audience. A post and a proposal may therefore differ in tone while sharing a voice.

To apply the voice, the skill has Claude use the "We Are / We Are Not" attributes from the guidelines, keep the brand personality consistent, incorporate approved terminology while rejecting prohibited terms, and follow the messaging framework and value propositions. Those elements hold for the coordinator's post and for the proposal alike. The model is described further in `references/voice-constant-tone-flexes.md`.